# The `messages` parameter

`messages` is the Claude API parameter that holds the input conversation, including on the beta `POST /v1/messages/count_tokens` endpoint. It is an array in which every item must be an object with a `role` and `content`. One request can contain up to 100,000 messages. Claude models are trained to operate on alternating `user` and `assistant` turns, and consecutive `user` or consecutive `assistant` turns in a request get combined into a single turn.

```json
[
  {"role": "user", "content": "Hello there."},
  {"role": "assistant", "content": "Hi, I'm Claude. How can I help you?"},
  {"role": "user", "content": "Can you explain LLMs in plain English?"}
]
```